Priya leads a product team whose shared UI library has grown messy over the years. Buttons are named three different ways, some screens use raw color values, and nobody wrote down how the date picker behaves. She wants one tool that can check the library, write up its parts and help add new ones.

The design-system skill in the Design plugin, published in Anthropic's knowledge-work-plugins GitHub repository, fits this work. It audits, documents or extends a design system. It is meant for three jobs: checking for naming inconsistencies or hardcoded values across components, writing documentation for a component's variants, states and accessibility notes, and designing a new pattern that fits the existing system. Priya can install the plugin with these commands:

```bash
claude plugin marketplace add anthropics/knowledge-work-plugins
claude plugin install design@knowledge-work-plugins
```